Three paths lead to the same 400 when a request demands a tool call from a Claude model that rejects forced tool use: a regular Claude API call, `count_tokens`, and Batches. The affected models are Claude Opus 5.5 and 5.6, Claude Sonnet 5.5 and 5.6, Claude Fable 5.1 and 5.2, and Claude Mythos 5.1 and 5.2. What triggers the error is a `tool_choice` of `{"type": "any"}` or `{"type": "tool", "name": ...}`. Code targeting these models is left with two working types: `auto`, where Claude chooses, and `none`, which blocks tools.